Devon, the owner of his agency's Claude Team organization, has a finished folder of instructions for writing client status reports and wants all account managers to have it today.

He can provision it as a skill, a packaged workflow that a Team or Enterprise owner adds for the whole organization. The steps are:

1. Go to Organization settings > Plugins & skills.
2. Click "Add" in the upper right corner.
3. Choose "Upload a skill" or "Create a skill."
4. For an upload, select a .zip file containing the skill. The archive must include a SKILL.md file.
5. To create one instead, enter the skill name and description in the modal and click "Create."

Since Devon already has files, he zips them with the SKILL.md inside and uploads them. The skill is immediately provisioned to all users in the organization.